The security policy of the Anthropic SDK for Rust is the SECURITY.md file in the anthropics/anthropic-sdk-rust GitHub repository. It addresses anyone who discovers a security vulnerability in the project and asks that person to report it responsibly. The policy also gives one direct prohibition on how such a finding is raised: "Do not open a public GitHub issue."